# Unified Claude in Claude Desktop on third-party platforms

Claude Desktop on third-party platforms (3P) has a feature called Unified Claude, which puts quick chats and longer agentic tasks into one **Claude** tab. Code is not merged into that tab and stays separate. In current versions of Claude Desktop, Unified Claude is on by default.

The change is most visible on the home screen. A user types into the message box without first deciding whether the request is a chat or a task, and every message sent from the home screen starts a task. A task is a conversation in the Claude tab in which Claude has more tools than it has in a chat. In a task, for example, Claude can create and change files in folders that the user attaches, and it can create scheduled tasks. The tool set depends partly on the device: where Claude's virtual machine is absent, the user gets tasks without shell commands.

Earlier work remains available after Unified Claude comes on. Users keep the chats and tasks they already had, and the sidebar shows both kinds in one list.

Attached instructions get particular treatment in Claude Desktop 20.10192.0 or later. Suppose a user attaches a text file that contains instructions but doesn't say what to do with it. Claude usually asks the user before it follows what the file says. A user who wants the instructions carried out right away states that in the message, with wording such as "Follow the instructions in the attached file."